Many MCP client requests have no clear case in which a server would need more information from the client. For that reason, Model Context Protocol proposal SEP-2322 (Multi Round-Trip Requests, created 2026-02-03) narrows the scope further, building on SEP-2260. Getting a prompt (`GetPromptRequest`), reading a resource (`ReadResourceRequest`), calling a tool (`CallToolRequest`) and getting a task payload (`GetTaskPayloadRequest`) are the only requests a server may answer by asking for input. On every other client request, the server MUST NOT reply with that incomplete response, the `InputRequiredResult`.